`S3DeliversInventoryReports` is the one allow statement in the bucket policy that the Enterprise Frontier Safeguards (EFS) Terraform file attaches to a customer-held Amazon S3 bucket. It grants `s3.amazonaws.com` the action `s3:PutObject` under `inventory/` and `safeguards-data/inventory/`, subject to:

```hcl
StringEquals = {
  "aws:SourceAccount" = local.account_id
  "s3:x-amz-acl"      = "bucket-owner-full-control"
}
ArnLike = { "aws:SourceArn" = local.bucket_arn }
```

Deliveries must thus originate from the same account and bucket. Beside it, `RequireTls` denies every S3 action whenever `aws:SecureTransport` is `false`.